**Finer-grained access: define in Okta, check in Anthropic**

An administrator who wants more precise control over which Okta tokens reach the Claude API can put additional information into the token and have Anthropic test it. On the Okta side, the information is added as a claim in the authorization server's **Claims** tab. On the Anthropic side, the Workload Identity Federation rule, which sets the conditions for exchanging a token, has to look at that claim. Two mechanisms can do so: a Common Expression Language (CEL) `condition` or the `claims` map.